**Which models support Claude's advisor tool?**

*Need the list. Also, can I combine any two?*

The advisor tool (beta, Claude API) supports these models:

- Fable: `claude-fable-5-2`, `claude-fable-5-1`, `claude-fable-5`
- Mythos: `claude-mythos-5-2`, `claude-mythos-5-1`, `claude-mythos-5`, `claude-mythos-preview`
- Opus: `claude-opus-5-6`, `claude-opus-5-5`, `claude-opus-5`, `claude-opus-4-8`, `claude-opus-4-7`, `claude-opus-4-6`
- Sonnet: `claude-sonnet-5-6`, `claude-sonnet-5-5`, `claude-sonnet-5`, `claude-sonnet-4-6`
- Haiku: `claude-haiku-5-5`, `claude-haiku-4-5-20251001`

Appearing on this list doesn't make every combination valid. The executor (the request's top-level `model`, which does the task) and the advisor (the tool's `model`, which gives guidance) must form a valid pair. One working example is `claude-sonnet-5` as executor with `claude-opus-5-6` as advisor.